Fatima administers phones for a chain of veterinary clinics. The appointments line needs one of its rules added now and changed next month, and she wonders whether each action has its own address.

In the Zoom Phone API all three actions share one path, and the HTTP method selects the action. The Phone reference in the partner-built Zoom plugin, found in Anthropic's knowledge-work-plugins repository, calls these items call queue policy subsettings and lists them with their operation IDs, where "CQ" stands for call queue:

```
POST   /phone/call_queues/{callQueueId}/policies/{policyType}   addCQPolicySubSetting
PATCH  /phone/call_queues/{callQueueId}/policies/{policyType}   updateCQPolicySubSetting
DELETE /phone/call_queues/{callQueueId}/policies/{policyType}   removeCQPolicySubSetting
```

Fatima fills in the queue's `callQueueId` and the `policyType` she wants to work on. She sends POST to add a subsetting, PATCH to update it later and DELETE to remove it. The base URL for each request is `https://api.zoom.us/v2`.